The retention period for sandbox state in Claude Managed Agents (beta) is 30 days. The count begins when the sandbox is created. This fixed period differs from the rule for session history, which is kept until you delete the session. A session's history can therefore still exist after the 30 days for its sandbox state have passed.